On the train between client visits, a wedding planner named Lucía has only her iPhone. She wants to browse the services that can show their own clickable screens inside a Claude chat.

Those are interactive connectors, which display an app from a connected service in the conversation. Claude for iOS and Android can narrow the Connectors directory to them:

1. Select **+** in the message box.
2. Select **Connectors**.
3. Select **+** at the top of the page to open the directory. If a menu opens, select **Browse connectors**.
4. In the directory, open the sort and filter menu and select **In-chat UI**.

The directory then shows only interactive connectors. A connector's row can also carry an **Interactive** label, which gives Lucía a second way to spot one as she scrolls.